The web tools `web_search` and `web_fetch` in Claude Managed Agents (beta) do not by themselves call for `unrestricted` networking, the mode that opens nearly the whole internet to the sandbox. As long as the developer can list the sites that the agent needs, `limited` networking is enough. In a `limited` cloud environment, the `allowed_hosts` list governs these two tools as well, so the sites belong in that list. There is a side effect to account for: every host added for the tools also becomes reachable by code running in the sandbox.